A retired radio technician has finished the setup and tutorial for a voice assistant example. Now he wants to talk to it, and he needs to know how to start it, when to speak and how to quit.

In the ElevenLabs <> Claude cookbook from Anthropic's claude-cookbooks repository, the WebSocket voice assistant is launched with one command:

```bash
python stream_voice_assistant_websocket.py
```

Recording is controlled from the keyboard. He presses Enter to start recording, speaks his question into the microphone, and presses Enter again to stop. The assistant then responds with natural speech. From there he can repeat the cycle with another question or press Ctrl+C to exit. The cookbook recommends running this script after understanding the concepts in its Low Latency Voice Assistant Notebook, which he has already done.